# Refactoring a Python client factory for `anthropic` 2.0.0

Many codebases wrap client creation in a helper that forwards every setting it has. Under the Python SDK v2, which uses Claude API version `2026-10-21`, this helper breaks whenever both values are filled in:

```python
def make_client(key, token):
    return Anthropic(api_key=key, auth_token=token)
```

Two or more of `api_key`, `auth_token`, `credentials`, `config`, and `profile` raise `ValueError`. The helper still works when one value is `None`, because `None` is not counted. The check also covers a single `copy()` or `with_options()` call. In v1 the error was `TypeError`, and it applied only to two of `credentials`, `config`, and `profile`. Platform clients follow their own rules, so `AnthropicAWS` takes both arguments without complaint and sends the key.

The refactor depends on why both values were present.

**Both were needed, for a gateway.** If the token authenticates to a gateway and the key is for the Claude API behind it, move the key into a default header:

```python
def make_gateway_client(key, token):
    return Anthropic(auth_token=token, default_headers={"X-Api-Key": key})
```

The gateway then removes its `Authorization` header before forwarding, since the Claude API expects one credential for each request.

**They served different callers.** Build one client and derive the other:

```python
base = Anthropic(api_key=key)
token_client = base.copy(auth_token=token)
```

The credential passed to `copy()` or `with_options()` replaces the existing one, whichever kind each is. A base URL and headers that came from the old credential's config or profile leave with it, and the new credential's take their place. A base URL that you passed yourself is kept.